Diego coordinates releases for a retail app. Last cycle a partner team delivered late, nobody had a fallback, and half the team forgot when the demo was. For the next plan he wants possible trouble and the schedule written down together.

The template of the `/sprint-planning` skill, in Anthropic's product-management plugin (repository anthropics/knowledge-work-plugins), has a table for each. The Risks table records every risk with its impact (what happens) and its mitigation (what to do):

```markdown
| Risk | Impact | Mitigation |
|---|---|---|
| [Risk] | [What happens] | [What to do] |
```

The Key Dates table pairs a date with each of four events: sprint start, mid-sprint check-in, sprint end/demo and retro. Diego's late partner delivery belongs in the first table and the demo date in the second.